Claude Desktop on 3P can sign users in to Microsoft Foundry with Entra ID in three ways: with a device code, through the system browser, or through the OS identity broker. Device code is what users get when nothing is chosen. To pick one, an administrator sets the **Entra ID sign-in flow** field to `device-code`, `browser` or `broker`. Since version 1.19367.0, the enum key behind that field has been `inferenceFoundryAuthFlow`.